Repositories that belonged to a project left behind in the earlier version can be scanned for vulnerabilities again by creating a fresh project for them. Two things come with that route: the old findings won't be in it, and both setup and scans cost tokens, billed at token cost. Moving the old project is no longer possible, because the move to the new experience of Claude Security, the Enterprise-plan beta, is over.